**How would you build an "orchestration mode" where Claude may spin up multiagent workflows without asking each time?**

Model the mode as a series of mid-conversation system messages, which are `role: "system"` entries appended to `messages` in the Claude Messages API on supported models such as `claude-opus-5-6`. The pattern has three parts. When the mode turns on, send a message granting standing consent to the expensive capability. While it stays on, add a short refresher every several turns. When it turns off, send an exit notice.

```json
{
  "role": "system",
  "content": "Orchestration mode is on. You may launch multiagent workflows automatically until told otherwise."
}
```

Each message goes at the end of the history, so switching modes leaves the cached prefix intact, and the permission carries operator-level priority.